**Zoom Phone outbound calling scopes compared across four levels**

According to the granular OAuth scopes reference in the Zoom plugin for Claude (anthropics/knowledge-work-plugins), Zoom Phone's Outbound Calling endpoints are organized at four levels: account, site, user and common area. Each level has its own resource name, which is the third part of a scope string.

The levels offer the same six endpoints. At any one of them, an app can get the outbound calling countries and regions, update the countries or regions, and list, add, update and delete exception rules. What differs is the scope name. Every scope in the table takes either an `:admin` or a `:master` suffix.

| Level | Read | Write | Update | Delete |
|---|---|---|---|---|
| Account | `phone:read:list_outbound_calling_rules` | `phone:write:outbound_calling_rule` | `phone:update:outbound_calling_rule` | `phone:delete:outbound_calling_rule` |
| Site | `phone:read:site_outbound_calling_rule` | `phone:write:site_outbound_calling_rule` | `phone:update:site_outbound_calling_rule` | `phone:delete:site_outbound_calling_rule` |
| User | `phone:read:user_outbound_calling_rule` | `phone:write:user_outbound_calling_rule` | `phone:update:user_outbound_calling_rule` | `phone:delete:user_outbound_calling_rule` |
| Common area | `phone:read:common_area_outbound_calling_rule` | `phone:write:common_area_outbound_calling_rule` | `phone:update:common_area_outbound_calling_rule` | `phone:delete:common_area_outbound_calling_rule` |

Site, user and common area scopes are regular. Each keeps a single resource name across all four actions, formed by placing `site_`, `user_` or `common_area_` in front of `outbound_calling_rule`.

The account level departs from this in two ways. Its resource name carries no level prefix, so it is simply `outbound_calling_rule`. Its read scope also changes form, becoming the plural `list_outbound_calling_rules`. That read scope serves both getting the account's countries and regions and listing its exception rules, while the account update scope serves both updating an exception rule and updating the countries or regions.